**If I ask Claude to switch my Android widget over to a different service, do I keep the list I typed into it?**

You lose it. A home screen widget that Claude made in the Claude app for Android (a beta feature on Pro, Max and Ultra plans) drops the data you entered when you ask Claude to change which services or actions the widget uses. Disconnecting or turning off an app the widget uses has the same effect. Your entries, such as counts and lists, are saved only on the device where you entered them and aren't in your backups, so copy down anything you want to keep before making either change.